**If I let Claude Code wire up user profiles for our Claude API integration, will it edit files or hit the API without asking me?**

It asks first on both counts. The Claude API skill bundled with Claude Code has a `user-profiles` subcommand that edits code only after you approve its plan, and it asks before sending API requests to test the changes.

Have the prerequisites ready: the organization that serves your end customers, and credentials to create user profiles and to send their IDs. Run `claude update`, then run this in Claude Code in the repository that builds your requests:

```text
/claude-api user-profiles
```

An engineer should review the new code. It won't send IDs until you turn on the setting named in the subcommand's final report.